**I'm new to this plugin. On a slow day, when the regulators have only put out minor things, what will the regulatory feed check tell me?**

You get a one-line report. The reg-feed-watcher skill in Anthropic's claude-for-legal regulatory-legal plugin sorts items into materiality tiers, and its digest shows three: always material, review-worthy and FYI, the lowest of them, which can hold things such as speeches, blogs and statements. If a check turns up nothing above FYI, Claude is instructed to report:

```
All quiet. [N] FYI items, nothing needing attention.
```

The `[N]` stands for the number of FYI items found. That matches how the skill treats the tier generally, since FYI items are counted and not summarized individually.